**Max page size for plugin lists? I only ever get 20 rows.**

Twenty is the default. On list endpoints of the Plugins API for Claude Enterprise organizations, `limit` defaults to 20 and has a minimum of 1. The maximum depends on what you are listing:

| List | Maximum `limit` |
| --- | --- |
| Plugins, installation settings, shares | 100 |
| Versions, marketplaces | 1,000 |

A plugin's version history, for example, can be fetched in large pages:

```
GET /v1/organizations/plugins/{plugin_id}/versions?limit=1000
```

Every list is ordered newest first, so the first row there is the most recent version. For anything beyond one page, pass the response's `next_page` cursor as `page`.